Connectors for an MCP tunnel in Claude Enterprise don't transfer to the tunnel that replaces it after a compromise. An Owner opens **Organization settings > Connectors** (https://claude.ai/admin-settings/connectors) and removes every custom connector that points at the old tunnel domain. If this tunnel's connectors are already removed, the step is skipped. The connectors are added again, with new URLs, as part of setting up the new tunnel.